**Commands and agents compared: access to MCP tools in Claude Code plugins**

Both commands and agents in a Claude Code plugin can call tools from an MCP (Model Context Protocol) server. The tool-usage reference in the plugin-dev toolkit's mcp-integration skill, published in anthropics/claude-plugins-official, says that after a server is configured its tools appear as `mcp__plugin_<plugin-name>_<server-name>__<tool-name>` and work in either component like built-in Claude Code tools. The two components differ in how access is granted.

**Commands** pre-allow the tools they use. Each tool's full name goes into the `allowed-tools` array in the command's frontmatter, the header block at the top of the file, and several names can share the array when separated by commas:

```markdown
---
allowed-tools: [
  "mcp__plugin_asana_asana__asana_create_task",
  "mcp__plugin_asana_asana__asana_search_tasks",
  "mcp__plugin_asana_asana__asana_get_project"
]
---
```

A command can also pre-allow all of one server's tools with a wildcard:

```markdown
---
allowed-tools: ["mcp__plugin_asana_asana__*"]
---
```

The reference advises using this sparingly and cautions: "Only use wildcards if the command truly needs access to all tools from a server."

**Agents** have broader tool access than commands, according to the same reference. An agent uses MCP tools autonomously, needs no pre-allowed list, and can use any tool Claude determines is necessary. The reference still asks that an agent document which tools it typically uses.

| | Command | Agent |
|---|---|---|
| Access | Tools pre-allowed in `allowed-tools` | Any tool Claude determines is necessary |
| Pre-allowed list | Full names, or a wildcard used sparingly | Not needed |
| Author's task | List the tools | Document the tools typically used |